# Worked example: resuming a Claude Managed Agents session that hit its budget

A developer uses Claude Managed Agents (beta) for a code migration. She created the session with a budget, a cap on its list cost, of "500". The unit is cents, so the cap is $5. The session reaches the cap and its work pauses.

Two updates can get it moving. She can replace the cap with a new `max_list_cost`, such as "1000" for $10, which works if it is strictly greater than the list cost consumed so far. She can instead remove the cap by sending `"budget": null`. Both updates resume the paused work automatically.

She wants the migration to finish without a cap and accepts that a removed budget can't be added back. In the Python SDK she passes `budget=None`:

```python
client.beta.sessions.update(session.id, budget=None)
```

Her teammates on other stacks would write the removal in their own syntax. TypeScript uses `budget: null`, Ruby uses `budget: nil`, and C# uses `Budget = null`. Java calls `.budget(Optional.empty())`, while Rust calls `.budget(Nullable::Null)`. Go needs `Budget: param.NullStruct[anthropic.BetaManagedAgentsBudgetLimitParam]()`. PHP sends it through `requestOptions: ['extraBodyParams' => ['budget' => null]]`, and the CLI takes `--budget null`.

Had she wanted to keep a limit, raising `max_list_cost` would have been the right update, since a non-null `budget` is accepted only while the session still has one.